**Can I leave ZDR-eligible customers in the Default Workspace and only make a new workspace for everyone else?**

Neither group belongs in the Default Workspace. On the Claude API, any user whose organization role allows API access can use that workspace. To separate end customers who are eligible for zero data retention (ZDR) from those who aren't, have an organization admin create a dedicated workspace for each group. The admin then turns on 30-day retention for the workspace that serves ineligible end customers. This workspace-based setup applies on the Claude API, Claude Platform on AWS, and Claude Models on Google Cloud (Anthropic managed).